Amara reviews code for an editor plugin that hosts an agent. She finds a shortcut: whenever any component reads a file named `SKILL.md` from an MCP server, even a user clicking through the resource browser, the plugin marks that workflow as loaded and approved.

The MCP Skills Extension (SEP-2640, created 2026-04-23) rules this out. An Agent Skill is activated only by the host's skill-loading path, which verifies content and applies any required approval. Hosts MUST NOT treat a `resources/read` of a `SKILL.md` arriving by another route as a load. Such routes include a generic resource-reading tool, a resource browser and a user inspecting the server.

A read of that kind grants no approval, opens no window of acting on the skill, and confers no standing on supporting files. A host returning the content to the model SHOULD handle it like any other resource read. If the team wants the read to load the skill, it routes the read through the skill-loading path.